**Ever since I went fullscreen in Claude Code, highlighting text doesn't trigger my terminal's copy-on-select, and Kitty hints act like nothing is selected. Bug?**

That's expected behavior. In fullscreen rendering (a research preview), Claude Code captures mouse events, and while it does, your terminal's native copy-on-select stops working. A click-and-drag selection lives inside Claude Code and never enters the terminal's selection buffer, which is why Kitty hints, tmux copy mode, and similar tools can't see it. Mouse capture is the most common point of friction with this mode, particularly over SSH or inside tmux.

Claude Code still writes your selection to the system clipboard. For a native selection, hold your terminal's key while dragging (`Shift` in most terminals, `Option` in iTerm2, `Fn` in Terminal.app), or set `CLAUDE_CODE_DISABLE_MOUSE=1` to turn capture off.